**Q: When did the TypeScript SDK pick up Claude Opus 4.5, and did anything else notable come with it?**

Claude Opus 4.5 support arrived in version 0.71.0 of the Anthropic TypeScript SDK, released on 2025-11-24. That single release also added support for four other things: Effort, advanced tool use features, autocompaction and Computer Use v5.

Because they shipped as a group, one version check covers all five. An install at 0.70.0 (2025-11-18) or earlier predates the whole set, and 0.71.0 is the release in which SDK support for Opus 4.5, Effort, the advanced tool use features, autocompaction and Computer Use v5 began.